**Q: Does `embed()` work for every Voyage AI model? I figured I'd just swap the model name.**

No. Swapping names works among the text embedding models, but Voyage AI by MongoDB makes several model families, and the Python method depends on the family. Its embedding models come in general-purpose, multimodal, contextualized, and domain-specific kinds, and it also makes rerankers, which order documents by relevance to a query.

| Family | Example model | Method |
| --- | --- | --- |
| Text embedding | `voyage-4` | `embed()` |
| Multimodal embedding | `voyage-multimodal-3.5` | `multimodal_embed()` |
| Contextualized chunk embedding | `voyage-context-4` | `contextualized_embed()` |
| Reranker | `rerank-3` | `rerank()` |

The domain-specific models, such as `voyage-finance-2` and `voyage-law-2`, are text embedding models, so they belong with `embed()`. When you move from a text model to a multimodal, contextualized, or reranking model, change the method along with the name.